An agent in a Claude Managed Agents session (beta) can try to reach an MCP server with no token at all, and the connection will error if that server demands authentication. This happens when the session's vaults, the stores of per-user credentials attached at session creation, contain nothing that matches the server. The platform does not skip the connection in that case: it attempts it unauthenticated. The field to compare against the server's address when checking for a match is the MCP credential's `mcp_server_url`.